**Revoking MCP sign-ins by hand after Claude Code fails to do it**

An MCP (Model Context Protocol) sign-in that Claude Code could not revoke has to be revoked manually. Read the service name in the error text, go to that service, and revoke the sign-in there, repeating the step for every sign-in when several are involved. Two Claude Code messages call for this action. A single failed sign-in produces `Couldn't revoke the MCP sign-in for`, and several produce `Couldn't revoke <N> MCP sign-ins`, with the count in place of `<N>`.